**Four mistaken beliefs about the eligibility mark when ZDR continues**

On Claude Platform, a platform puts an eligibility mark on a customer's user profile for Enterprise Frontier Safeguards (EFS). These errors come up when a customer leaves EFS but will be served with zero data retention (ZDR).

*"Ending EFS always means removing the mark."* The usual sequence is to move traffic off EFS and then remove the mark, but ZDR customers are the exception. EFS and ZDR share one mark, so the platform leaves it in place and moves only the traffic.

*"Everyone leaving EFS goes to the same workspace."* Most customers' requests go through the workspace without EFS. A customer moving to ZDR belongs in the workspace for ZDR traffic, unless the rules for stopping ZDR apply.

*"After the move, the user profile ID can be dropped from requests."* The platform keeps sending it. Only the workspace that receives the requests changes.

*"Deleting the profile and starting over is a harmless reset."* Deletion takes the mark with it, and that mark is the one covering ZDR. As long as the platform serves the customer, their user profile shouldn't change. When a replacement is truly needed, it has to stay within the limit on changes, and order matters: a customer who keeps ZDR is moved to a new, approved user profile first, and only then is the old one deleted.